**Tracking five AI experiments in a table**

To record what happens when you try AI on your work, keep each trial beside its hypothesis and its outcome. A made-up example pairs "Have Claude write a script that matches image files to plate maps" with the hypothesis that Claude can save two hours of hand matching per experiment. Five such rows sit under the headings Experiment, Hypothesis and Results, with Results blank until you run each one. Claude creates this table as the "experiments" file in Claude Academy's AI Fluency for Scientists (beta).